Expect a different URL, and possibly no earlier messages on your phone or browser, when you replace a Remote Control session because the Trusted Devices requirement now covers you. Remote Control is how Claude Code exposes a local session to those devices. The replacement is created by running `/remote-control` at the Claude Code prompt in your terminal, after which you open it from the phone or browser. Users who set `DO_NOT_TRACK` or `DISABLE_TELEMETRY` should review Remote Control's requirement for them beforehand. Claude Code asks for this with `Trusted devices now required — run /remote-control to start a new session`.